**Migration notes: renaming a skill's folder with the Anthropic Terraform provider**

Suppose an `anthropic_skill` resource, which publishes a folder of files as a skill, uses the folder `invoices` and the team prefers `billing-rules`. The edit looks cosmetic, but three rules link together and make it destructive.

First, the `path` of every `file` block begins with the same top-level folder, and `SKILL.md` lives directly inside it. All paths therefore change at once. Second, that folder's name must match the `name` in the `SKILL.md` frontmatter, so the frontmatter changes too. Third, changing that `name` replaces the skill, and replacement deletes every version of it. A change to `display_name` has the same result.

If losing the versions is acceptable, turn deletion protection off before the rename. The `deletion_protection` argument defaults to `true`, and a plan that replaces a protected resource fails. The provider reads the setting from state, so it needs its own apply:

```hcl
resource "anthropic_skill" "invoices" {
  # ...
  deletion_protection = false

  file {
    path   = "invoices/SKILL.md"
    source = "skills/invoices/SKILL.md"
  }
}
```

After that apply, set `name` to `billing-rules` in the frontmatter and update the path:

```hcl
  file {
    path   = "billing-rules/SKILL.md"
    source = "skills/invoices/SKILL.md"
  }
```

In this block `path` is the file's location in the skill, while `source` is its location on disk. A block can use `content` for text written in the configuration instead, but it sets exactly one of `source` and `content`. Binary files work through `source`.